# Questions about what an agent may do with an MCP event

MCP Events (`io.modelcontextprotocol/events`) is a Beta MCP extension that can wake an agent when something happens upstream, even with no user present. The answers below use an agent subscribed to incoming email.

**Can the payload go straight into the model's context?**
It should not. Event payloads come from external systems, here from whoever wrote the email, and they can carry prompt injection. Regard a payload as untrusted, handle it as you would a tool result, and sanitize or sandbox it before a model sees it.

**Why does the event hold only a sender, a subject and an ID?**
Servers are expected to keep payloads minimal, with just enough to identify the event and triage it. If the agent decides that the message deserves attention, the client retrieves the full content through tools.

**The agent received the event. Does that mean it may reply to the email?**
No. Receiving an event authorizes nothing. Any tool call that the agent makes afterward, whether to fetch the message or to answer it, is subject to normal MCP authorization.

**When does the server check permissions?**
It checks at two points. When the subscription is created, it verifies that the principal is allowed to subscribe with the arguments given, such as a filter for one sender. When an event is delivered, it checks again.

**What happens if access to the mailbox is withdrawn later?**
The server terminates the subscription once access is revoked.